Order matters when a platform screens a customer for Enterprise Frontier Safeguards (EFS) and has criteria that Anthropic approved in writing: those criteria come before the match against Anthropic's eligibility list. A more basic limit holds for every platform in the standard flow. A customer who hasn't got an agreement directly with the platform cannot be eligible at all and is handled as a customer without EFS. This limit is the direct agreement requirement.